A bucket shown as **Draining** in Enterprise Frontier Safeguards (EFS, in beta) has no workspace using it now, though one did before. During that status, leave the customer-owned Amazon S3 bucket, its versioning, its lifecycle rules, its KMS key and its IAM roles in place. Whether you moved to a new bucket or stopped using yours, keep the old one and Anthropic's access until everything in it is past the retention period and it's no longer listed under **Storage destinations**. Some objects remain in the bucket afterward.